Publishing designs to Meta as ads, which are created in a PAUSED state, and analyzing ad performance through insights, report and radar analytics are handled by the QuickDesign CLI's `meta` commands; the QuickDesign skill documents them in `references/deploy-meta.md`. Someone on claude.ai in the browser who asks about QuickDesign is served by `references/connecting-claude-ai-via-mcp.md`, which covers connecting via MCP and what stays CLI-only. If a brand search with `spy brands --search` finds nothing, the steps are to confirm, resolve the Facebook page and call `spy add`, as laid out in `references/spybrands-add-on-miss.md`.